A generic helper that removes resources from Claude Managed Agents (beta) cannot treat agents and sessions identically. For a session it may either delete or archive; for an agent, archiving is the only option, and that step is permanent. The delete path therefore exists just once, as DeleteSession (`DELETE /v1/sessions/{session_id}`). The archive path exists for both and is always a `POST`: ArchiveSession at `/v1/sessions/{session_id}/archive` and ArchiveAgent at `/v1/agents/{agent_id}/archive`. The Python and TypeScript SDKs mirror this, offering `client.beta.sessions.delete` with no matching delete method on `client.beta.agents`.